When one call to `GET /v1/compliance/groups` (List Compliance Groups, Claude API) does not return every group, the response signals it and supplies a way to continue. Whether further records lie beyond the current results is reported by the boolean `has_more`. The token for fetching them, which belongs unparsed in the `page` parameter of the following request, is found in `next_page`. These two fields appear as follows in an example response:

```json
"has_more": true,
"next_page": "cGFnZV90b2tlbl9leGFtcGxlXzE3MzQ1Njc4OTA="
```